Tasklet's engineering team of five used Claude Code for all internal development, according to Anthropic's case study on the startup. The team shipped production code 4+ times per day and had put out major architectural releases roughly every three weeks since launch. CEO Andrew Lee said, “It’s amazing what we can do with five engineers and Claude Code.”